SCIM directory sync provisions and deprovisions Claude or Claude Console users automatically from assignments in the Identity Provider (IdP), and users do not have to log in first. Without group mappings, anyone assigned to the IdP app is provisioned to all organizations joined to the parent organization, and anyone removed from the app is removed automatically, while roles and seat types are still changed manually. SCIM is available for Enterprise plans and for Console organizations with their own parent organization or an Enterprise one, and not for Team plans.